**What exactly gets throttled on the Claude Messages API? Just request count?**

Three things are measured, for each model class:

- RPM: requests per minute
- ITPM: input tokens per minute
- OTPM: output tokens per minute

Going over any single one is enough to get a 429 error, so you can be well under your request count and still be throttled on tokens. The error describes which of the limits you exceeded, which tells you what to reduce. If the response includes a `retry-after` header, its value is a number of seconds, and your client should wait that long before it sends the request again.